The `eager_input_streaming` field belongs to fine-grained tool streaming, a feature that Claude Models on Google Cloud (Anthropic managed) supports with no beta label. One caveat applies on this Anthropic-operated platform: a request that includes the field may come back with a 400. The remedy is to leave `eager_input_streaming` off and send the request without it.